**Who controls TLS termination in the Claude Code sandbox**

A repository has no way to make Claude Code's sandbox proxy start terminating TLS, and it can't hand the proxy a certificate authority either. That control belongs to user and managed settings. Suppose both your user settings and your organization's managed settings configure termination: the managed value is the one used. A value passed with `--settings` outranks user settings but loses to managed settings. These rules apply to the experimental key `sandbox.network.tlsTerminate`.